XML tags can be combined with other prompt engineering techniques to create "super-structured, high-performance prompts" for Claude, according to a reference answer in the evaluation set of the July 2024 Claude Cookbook guide "Retrieval augmented generation". Two techniques are named. Multishot prompting, which supplies examples in the prompt, uses `<examples>` tags. Chain of thought, which has Claude reason step by step, uses `<thinking>` and `<answer>` tags.

```xml
<examples>...</examples>
<thinking>...</thinking>
<answer>...</answer>
```